The box-office assistant for a regional theater lets Claude look up showtimes and remaining seats through functions in the theater's own code. Its developer wrote a `while` loop that inspects each reply, picks the function Claude asked for, runs it and sends another request with the answer. Every new function adds another branch.

The Anthropic TypeScript SDK replaces that loop with `client.beta.messages.toolRunner()`. A tool is a function of yours that the model can call through the Messages API. The runner passes the inputs generated by the chosen model into the matching tool and returns the tool's result to the model. The method belongs to the SDK's `beta.messages` namespace.

```typescript
import { betaZodTool } from "@anthropic-ai/sdk/helpers/beta/zod";
import { z } from "zod";

const client = new Anthropic();

const seatsTool = betaZodTool({
  name: "get_seats",
  inputSchema: z.object({ show: z.string() }),
  description: "Get the remaining seats for a show",
  run: (input) => `${input.show} has 14 seats left`
});

const finalMessage = await client.beta.messages.toolRunner({
  model: "claude-opus-5-6",
  max_tokens: 1000,
  messages: [{ role: "user", content: "Any seats for Hamlet?" }],
  tools: [seatsTool]
});
```